A teacher with students at several reading levels, a trainer with staff at different experience levels, a team writing onboarding guides by role and a writer of customer docs for varied audiences all share one need: several finished versions of the same material. When the starting point is a single photo or scan of a page, the tool also has to pick up fine print, captions and the labels on diagrams. Claude Cowork running Claude Opus 5.5 handles this job, reading the page in detail and returning a separate file per audience.